Must cart, order, policy, and fulfillment services all be connected before a retailer can trial a shopping agent on Claude? They need not be. The retailer can write real implementations for search and for product details, then leave stubs behind everything else in the backend interface that links the agent to its systems. That reduced scope is enough for a pilot of Claude for commerce, the open-source blueprint that you fork and adapt.